**Multimodel architectures: the two measured shapes**

Multimodel architectures on Claude Platform add a second model, and Anthropic measured two shapes. An advisor serves a lower-cost model that stalls only on hard decisions. It can help only when that model consults it, so two checks come first: price the advisor's model alone at low effort, and measure the consult rate. An orchestrator handles work that exceeds one context window by splitting it and handing the parts to lower-cost models.